A calendar row sent down the wrong path costs nothing to fix before any Canva designs exist, but it does carry a cost once they have been generated. For that reason, after revising a campaign's posting calendar until the owner approves it, Claude is told to state how many rows go through Canva and how many through text-only drafting before continuing. In Anthropic's small-business plugin, this review is Checkpoint 1 of the canva-creator skill.